The `tres-asset-balance-validation` skill in the TRES Finance plugin for Claude Code batches its position lookups with GraphQL aliases, labels such as `a1:` and `a2:` placed before each call. Every alias holds one wallet+platform+application combination of `getStatelessWalletsPositions`, so several run in a single query. The skill keeps each batched query to about 6 aliases at most to avoid timeouts.

```graphql
query {
  a1: getStatelessWalletsPositions(walletIdentifiers: ["0x..."], platform: ETHEREUM, application: "aave-v3") {
    walletIdentifier displayName positionType platform id
    children { symbol amount assetIdentifier fiatValue }
  }
  a2: getStatelessWalletsPositions(walletIdentifiers: ["0x..."], platform: ETHEREUM, application: "verse") {
    walletIdentifier displayName positionType platform id
    children { symbol amount assetIdentifier fiatValue }
  }
}
```